A grocery chain's demand-forecasting agent occasionally gets a blank reply from Claude, and its developer throws that reply away. A minute later the forecast job finishes, and it is unclear which message should carry the numbers.

The agent uses async tools on the Claude Messages API: it answers a slow call with a `tool_result` whose `status` is `"running"` and sends another `tool_result` for that call later. An application might leave a response out of `messages` when it is empty, or when `max_tokens` cut it off in the middle of a tool call. The `user` message that the application sent last is then still the end of `messages`, so the forecast goes into that same message.

One limit applies: a message can contain only one result for each call. The developer must check what the message already holds for the forecast call before adding a block.